Dele's deployment plugin works on his own machine. Once teammates install it from the company's Git-hosted marketplace, its script fails because it can't find `../shared`, a helper folder that sits beside the plugin in the repository.

Copying is the cause. Claude Code copies a marketplace plugin like this one at install into `cache/<marketplace>/<plugin>/<version>/` under the plugins root, which is `~/.claude/plugins` unless `CLAUDE_CODE_PLUGIN_CACHE_DIR` is set, and it loads that copy. Files outside the plugin directory aren't copied, so a path above the plugin root no longer leads to them. Dele should move the helpers his script needs inside the plugin directory.

Only some marketplace plugins avoid the copy and load in place: relative-path plugins in a marketplace added from a local path, and `command`-source plugins in link mode.